Priya supports a claims team and has two tab-separated exports of labeled tickets. She has been splitting each line by hand and wants clean records for testing a Claude-based classifier. The Claude Cookbook guide "Classification with Claude" (published May 19, 2024) handles this step in Python with pandas. It reads its insurance support tickets from `./data/test.tsv` and `./data/train.tsv` by passing `sep="\t"` to `pd.read_csv`. Each resulting DataFrame, the pandas table type, then becomes a list of dictionaries with a "text" key for the ticket and a "label" key for its category.

```python
import pandas as pd

data = {"train": [], "test": []}

def dataframe_to_dict_list(df):
    return df.apply(lambda x: {"text": x["text"], "label": x["label"]}, axis=1).tolist()

test_df = pd.read_csv("./data/test.tsv", sep="\t")
data["test"] = dataframe_to_dict_list(test_df)
train_df = pd.read_csv("./data/train.tsv", sep="\t")
data["train"] = dataframe_to_dict_list(train_df)
```

Priya can reuse the helper unchanged if her files have `text` and `label` columns.